One bucket looks at how old an object is, and the other at whether all of the object's content has expired. The first is Google Cloud Storage, where lifecycle rules delete objects older than 28 days, with permanent removal a day or more afterward. The second is Amazon S3 on Claude Platform, where Anthropic waits until an object's entire contents pass the retention period (up to 28 days from the request), though old versions and some objects remain longer. Both rules govern Sealed Safety Data, the encrypted prompts, responses, and model reasoning of the Enterprise Frontier Safeguards beta.